**Our Compliance API Activity Feed used to show account events for members on domains we never verified. They stopped in November 2026. Did we break something?**

Nothing broke on your side. Until about 17:00 UTC on November 13, 2026, the Activity Feed could record account-level activities (those belonging to a member's account, such as `user_logged_out` or `trusted_device_enrolled`) for members on unverified email domains. The feed now records them only for members on domains that the parent organization has verified.

The older entries are not removed; they stay in the feed. To resume recording for those members, verify their domains. Recording starts at verification, with no backfill of the gap.